Raw web pages carry navigation and boilerplate alongside the content a reader actually wants, and the extra material takes up tokens. One plugin in the Claude marketplace removes both and returns clean Markdown, keeping the title, description and structure of the page. It works on any public URL, and the token-efficient result is called an AIDocument. That plugin is Lyrenth.